Someone preparing a lecture, a class, a workshop or a town hall may know which questions to put to the audience without having any slides yet. Describing those questions is enough to get the matching interactive slides, and Mentimeter claims that a meeting idea becomes a presentation in seconds this way. The tool that does it is Menti, Mentimeter's plugin for Claude.